An hour before a final interview, a school principal wants to gather what is on file about one teaching applicant: the résumé, assessments, questionnaires and the conversation so far. She asks how much of that Claude can retrieve from Breezy Hire.

Breezy HR MCP, the Claude marketplace plugin that connects Claude directly to a Breezy Hire instance, has eleven tools for retrieving candidate data:

- `get_candidate`
- `get_candidate_assessments`
- `get_candidate_background_checks`
- `get_candidate_conversation`
- `get_candidate_custom_attributes`
- `get_candidate_custom_fields`
- `get_candidate_documents`
- `get_candidate_meta`
- `get_candidate_questionnaires`
- `get_candidate_resume`
- `get_candidate_stream`

The four items on her list line up by name with `get_candidate_resume`, `get_candidate_assessments`, `get_candidate_questionnaires` and `get_candidate_conversation`. Custom attributes and custom fields each have a separate tool. The integration accepts natural language, so she can ask about the applicant in plain words.